**Anthropic marked our Linked billing app Not approved. I figure I fix the problem, save, and it goes back into the queue automatically?**

It won't. After a **Not approved** result for a Linked billing app (Claude Platform OAuth, beta), editing the app doesn't begin a new review, and you can't republish it yourself in the Claude Console. The way to get another review is to ask Anthropic support: `https://support.claude.com/en/articles/9015913-how-to-get-support`.

If the rejection was for a change to an app that was already live, the change isn't rolled back. It remains in effect, and only people on your **Test users** list can make new connections to the app.